The URL registered with Anthropic and the URL written in the token are expected to be identical. With Idira Secure Workload Access (SWA) and Workload Identity Federation for the Claude API, those two values are the federation issuer's `issuer_url` and the `iss` claim of the JWT-SVID (SPIFFE identity token). Provided the claim really holds the SWA trust domain's issuer URL, copy it into `issuer_url` character for character, including any slash at the end. This is the fix when the Claude Console's Authentication events tab reports `jwt_issuer_mismatch`.